Thirty minutes is the default timeout when the QuickDesign CLI goes back to polling a video job that was started earlier. The `--timeout` flag changes it, and `-o path` downloads the finished video. A job ID alone is not enough here, because the provider name is passed as an argument too, as it is for the one-shot `video status <provider> <jobId>` and the job listing `video history <provider>`. The command in `@quickdesign/cli` that resumes polling is `video wait <provider> <jobId> [--timeout] [-o path]`.